The owner of a small catering company needs different LinkedIn help on different days. Sometimes she has one idea to get out, sometimes a whole week to fill, and at month's end she wants to know what worked.

Four guided workflows are built into the Taplio plugin for Claude, and each matches one kind of job:

- **Post now** goes from idea to queued draft in one exchange.
- **Performance debrief** covers what worked this month and what to do next.
- **Build a series** pulls inspiration from Taplio's database of 5M+ viral posts, a figure that Taplio gives.
- **Plan your week** produces a full week of content, drafted and scheduled.

Her single idea fits Post now, the empty week fits Plan your week, and the monthly question fits Performance debrief. Taplio states that nothing reaches LinkedIn until she grants Claude permission to schedule or publish.